**At what point can evaluation begin if I combine outcomes with dynamic workflows?** *First project on Claude Managed Agents. I sent `user.define_outcome`, and I expected the agent's work to be evaluated partway through a long workflow run.*

Nothing is evaluated mid-run. In a Managed Agents session (beta) with an outcome defined, no evaluation starts while a workflow run is running.

After the run's `workflow_run.status_ended` event, the server sends the agent an ending notice and the agent takes a turn on it. That turn can start an evaluation. The notice itself never shows up as an event, although the events of the agent's turn do, so watch for that turn. It's an opportunity for an evaluation to start and doesn't guarantee one.